**I'm new to administering Claude for Government. Seat tier versus role: aren't those basically the same thing?**

They control different things. A seat tier is a named level of access, and it determines which Claude models a user gets and what their usage limits are. A role decides whether the user can access the organization admin portal. So if someone needs different models or limits, look at their seat tier; if they need to get into the admin portal, look at their role. When your tenant has a SCIM connection to your directory, an organization owner can map directory groups to seat tiers and to roles on the Group mappings page.